Lucía is a data analyst who recently started using Claude Code in her terminal. She has heard that ready-made extras exist for things like Git work, but she doesn't know any of their names, so she has been searching the web and guessing.

Claude Code has a built-in browser for these extras, which are called plugins. In a terminal session, she runs the command with no plugin name:

```text
/plugin
```

A panel opens on the **Discover** tab, which lists the plugins from her marketplaces, the listings that plugins are installed from. Anthropic's official marketplace is added automatically the first time she starts an interactive terminal session, so she has it already. She types to search the list, then presses **Enter** on a plugin to open its details and read its description before deciding to install.